**Q: We've run agents in production for a while, and outbound traffic is what I watch most closely. What does Cloudflare offer there as a sandbox provider for Claude Managed Agents?**

Cloudflare is one of the supported providers for self-hosted sandboxes, the environments where a Claude Managed Agent executes tools under your control. As Anthropic described it on May 19, 2026, Cloudflare runs sandboxes at scale using microVMs and lighter-weight isolates. Outbound network requests are in your control through three capabilities:

- zero-trust secrets injection
- customizable proxies that audit, reroute or modify egress (outbound traffic)
- connections to internal services over Cloudflare's network

Self-hosted sandboxes were in public beta at that date.